**The "Team and Enterprise plans" collection in the Claude Help Center**

The Claude Help Center, at support.claude.com, groups its articles into collections, and a collection can contain smaller collections of its own. One of them, titled "Team and Enterprise plans", is aimed at running Claude for an organization. Its stated scope has three parts: setting up a workspace, adding seats, and administering Claude across the organization. It is listed under All Collections, and its address is https://support.claude.com/en/collections/9387370-team-and-enterprise-plans.

Seven sub-collections divide the material. In the order in which they are listed, with the number of articles in each, they are:

| Sub-collection | Articles |
|---|---|
| Plan overviews | 3 |
| Get started | 8 |
| Billing | 7 |
| Admin management | 38 |
| Analytics and usage | 6 |
| Capabilities | 12 |
| Security and compliance | 22 |

Together these add up to 96 articles. The distribution is uneven. Admin management is the largest sub-collection, and Security and compliance comes second, so those two hold 60 of the 96 articles between them. Plan overviews is the smallest.

Both plans share this one collection: the title names Team and Enterprise together, and none of the seven sub-collections is named after a single plan. They are named by topic instead. A reader who administers Claude on either plan therefore begins at the same page and then chooses among Plan overviews, Get started, Billing, Admin management, Analytics and usage, Capabilities, and Security and compliance according to the subject of the question.